**One-hour TTL for Claude prompt caching in Rust. Syntax?**

In the Claude API Rust SDK (in beta), build the value with `CacheControlEphemeral::new().ttl(CacheControlEphemeralTtl::OneHour)`. TTL means time to live, the lifetime of the cached content. Pass that value to `cache_control(...)` in the spot where `CacheControl::ephemeral()` would otherwise go:

```rust
let system = TextBlockParam::new(long_system_prompt)
    .cache_control(CacheControlEphemeral::new().ttl(CacheControlEphemeralTtl::OneHour));
let message = client.messages().create(params.system([system])).await?;
```

The rest of the request stays as it was. Watch the type names, which are easy to confuse: the one-hour form starts from `CacheControlEphemeral`, and the duration is the `OneHour` value of `CacheControlEphemeralTtl`.